**I assumed anything the list call returns can be written back. I posted `enqueued_batch_requests` for a workspace and got a 400. Bug?**

That's expected. The list endpoints of the Claude Rate Limits API can report limiter types that are readable but not settable, and `enqueued_batch_requests` is one. Sending such a type to the Set Workspace Rate Limits endpoint produces a 400 error. On a `batch` group, only `requests_per_minute` can be set.

Clearing, done by sending `value: null`, is more permissive. Any settable type can be cleared on any `model_group`, `web_search`, or `batch` group. That covers `requests_per_minute`, `input_tokens_per_minute`, `output_tokens_per_minute`, `input_tokens_per_minute_cache_aware`, `tokens_per_minute`, `tokens_per_day`, the fast mode types `fast_itpmca` and `fast_otpm`, and `tool_uses_per_second`. Filter out unsettable types before writing listed values back. Claude Platform on AWS doesn't support setting workspace limits.